Running a cleanup step twice and running a setup step twice end differently in the Claude Tag API (beta, Claude Enterprise organizations only). Removing a Bundle that was already removed from a Slack channel or workspace gives `404`. Adding one that is already there gives `200` and the record that exists. That record is the Bundle target, and its ID comes back unchanged when a detach is followed by a new attach of the same pair.